A value that Helm changed silently, or a self-hosted Claude Managed Agents server that won't start, can trace back to missing quotation marks in the settings file. The trouble arises when a setting expects text but the unquoted YAML value could be taken for a number or a boolean. Digits with a leading zero are one such case, and the safe form for that text value is the quoted string `"0123"`.